**I'm mocking HTTP for tests of code that uses the Anthropic Rust SDK. I stubbed `/v1/organizations/spend_limits/increase_requests` to match the method chain, and it never gets hit. Why?**

The URL does not follow the method chain here. The Rust accessor is `client.organization().spend_limits().increase_requests()`, but the HTTP path is `spend_limit_increase_requests`, placed directly under `/v1/organizations` and not nested under `spend_limits/`.

The two methods that read spend limit increase requests are these:

- `list(IncreaseRequestListParams)` calls `GET /v1/organizations/spend_limit_increase_requests` and returns `Page<SpendLimitIncreaseRequest>`.
- `retrieve(IncreaseRequestRetrieveParams)` calls `GET /v1/organizations/spend_limit_increase_requests/{spend_limit_increase_request_id}` and returns `SpendLimitIncreaseRequest`.

Point your stubs at those paths, with the singular `spend_limit` joined to the rest by underscores. The return types shown are what awaiting each call produces.